After moving her proteomics project from the standalone Claude Science app into Claude, Maren kept working in an old conversation. Claude knew the project's background, yet new details she mentioned never seemed to be saved for later. A 45 MB results table that had come over was also unusable there.

Both symptoms have the same fix: start a new chat in the project. Project memory moves with the project (except for organizations with HIPAA compliance enabled), and Claude uses it in new chats there. In chats she moved, Claude can read project memory but can't add to it. If memory is turned off in a moved chat, a new chat in the project is again the remedy. A file over 30 MB that came over is also used from a new chat started in its project.